The `cmek_preserve` type appears in an organization's Compliance API Activity Feed when Access Transparency logs a preservation, which is Anthropic keeping specific content beyond the standard retention window. Who started the preservation makes no difference: a human reviewer and an automated safety pipeline both cause the event. No other Access Transparency event can be initiated by automated processing. This request lists preservation events:

```bash
curl --fail-with-body -sS -G \
  "https://api.anthropic.com/v1/compliance/activities" \
  --data-urlencode "activity_types[]=cmek_preserve" \
  --data-urlencode "limit=50" \
  -H "x-api-key: $ANTHROPIC_COMPLIANCE_ACCESS_KEY" \
  -H "anthropic-version: 2026-10-21"
```